`SKILL.md`, the file that defines a skill for Claude, has YAML frontmatter with just two required fields. `name` is a unique identifier for the skill, written in lowercase with hyphens for spaces. `description` is a complete description of what the skill does and when to use it. The anthropics/skills README shows them this way:

```markdown
---
name: my-skill-name
description: A clear description of what this skill does and when to use it
---
```